**We'd like to pilot Snowflake with just the analytics channel. If I add the connector in Claude Tag, it stays off until I enable it per channel, right?**

It's the opposite. The first credential you add for a service such as Snowflake from the **Claude's connectors** tab (Organization settings > Claude Tag > Claude's connectors) is on in every workspace and every channel as soon as you save it. There's no separate switch-on step after clicking **Connect**.

For a limited pilot, look into where a new connector applies before saving, and set the narrower reach then. Otherwise Claude can run read-only queries against the warehouse from any channel, within whatever databases and schemas the dedicated Snowflake user's role allows.